A code-review bot's maintainer has seen eval scores wobble as effort rises, with a higher setting sometimes scoring below a lower one. She worries that this undermines the habit of abandoning a Claude model tier as soon as one effort level passes.

It does not. In an eval-driven cost search over model tiers and effort levels on the Claude API, the first cell in a tier's row to clear the quality floor becomes the incumbent, and the rest of that row is dropped. The argument is purely about price: every higher-effort cell in the row costs more than the passing cell. If such a cell clears the floor, it loses on cost. If it misses the floor, it is out anyway. No assumption about quality is involved, so the rule survives scores that are non-monotonic in effort.